**Annotated sequence: a trip planner makes three tool calls at once**

A trip-planning application on the Claude API uses `claude-opus-5-6` and defines three tools of its own: `get_weather`, `search_trains` and `quote_hotels`. All three are user-defined, which means that the application runs them and Claude only requests them. A traveler asks for a weekend plan in Lyon.

**Step 1: the request for tools.** One response comes back holding three `tool_use` blocks, each with the input for one tool. Several calls in one response are normal, and all of them must be handled before the conversation moves on.

**Step 2: execution.** The application runs each tool with the input it was given. The weather lookup succeeds. The train search fails because the station name matches nothing. The hotel quote is slow.

**Step 3: one reply.** All three results travel in a single `user` message:

| Tool | What the message carries |
| --- | --- |
| `get_weather` | A `tool_result` with the forecast |
| `search_trains` | A `tool_result` with `"is_error": true` and the text "No station named 'Lyon Central' was found" |
| `quote_hotels` | A running result, if the application uses async tools |

**Step 4: Claude's reaction.** Given a flagged failure with an informative message, Claude (here Claude Opus 5.6) typically acknowledges the error. It then tries a different approach, such as another station name, or asks the traveler to clarify.

**Step 5: the late outcome.** The hotel quote's real outcome follows in a later message. This two-part answer belongs to async tools. Otherwise the application finishes the hotel call first and puts its result in the same `user` message as the other two.